`client.Messages.Batches.List` is one of the Anthropic C# SDK methods that return a paginated list, and its results can be read in two ways. Auto-pagination calls `Paginate` on the page and delivers items one by one across all pages. Manual pagination works one page at a time: the `Items` property holds the current page's results, `HasNext` reports whether another page exists, and `Next` requests it from the Claude API.

```csharp
var page = await client.Messages.Batches.List();

// Auto-pagination
await foreach (var item in page.Paginate()) { Console.WriteLine(item); }
```